**What is "The Cube" at Cox Communications?**

The Cube is an internal Cox Communications project. Eric Pace, Head of AI at Cox, described it in a Q&A with Anthropic published June 25, 2026, as "a six-layer set of data and AI-generated inferences about customer behavior." It did not replace the company's earlier analytics. Pace said it was built on top of the classic machine learning and data science that Cox already had. He brought up The Cube as an example when he and Cox president Mark Greatrex were asked how they brought skeptical leaders along on AI.